# How settings layer in the TypeScript Agent SDK

An application built on the TypeScript Agent SDK (`@anthropic-ai/claude-agent-sdk`) can receive configuration from settings files on disk, from options passed in code, and from managed policy. These sources combine by fixed rules.

**Files against files.** When more than one settings file is loaded, most settings resolve in this order, strongest first:

| Rank | Source | Path |
| :- | :- | :- |
| 1 | Local | `.claude/settings.local.json` |
| 2 | Project | `.claude/settings.json` |
| 3 | User | `~/.claude/settings.json` |

The order covers most settings, not every one.

**Code against files.** Permission rules are cumulative. Rules supplied through the `allowedTools` or `settings` options are added to the rules the three files already contain, and they do not replace them. Single values behave differently: for most of them, Claude Code prefers the value in the `settings` option over the one in any of the files.

**Managed policy against code.** Where a managed policy setting and a programmatic option name the same key, the managed value is the one that takes effect. Exceptions exist, and an `effortLevel` passed to `applyFlagSettings()` is one of them.

**How a rule can reach the local file at run time.** The `canUseTool` callback, which stands in for the interactive permission prompt, may receive `suggestions`, an array of `PermissionUpdate` objects meant to stop the user from being asked again about the same tool. A Bash prompt can carry a suggestion whose destination is `localSettings`. If the callback returns that suggestion in `updatedPermissions`, the rule is written to `.claude/settings.local.json` and survives into later sessions.